A string comparison keeps failing good answers in Tomás's test script. His internal wiki assistant often says the right thing in different words, or adds a code sample, and the script marks it wrong. What he needs is grading on substance, which the Claude Cookbook guide "Retrieval augmented generation" demonstrates with a Claude model as judge.

In the run recorded for that guide (July 2, 2024), Claude 3.5 Sonnet judged answers written by Claude 3 Haiku. It marked an answer correct when the core information matched the reference answer and nothing contradicted it. Extra detail did not count against an answer: one reply about system prompts added code examples and still passed. A small omission was also tolerated, as when an answer gave the June 27, 2024 release date and features but skipped the tab names. Tomás can swap his exact match for this kind of judge.